**"Anthropic could not assume the verify role" on S3 activation**

*Activating External Storage for our new S3 bucket fails, and the first `failed_checks` message begins "Anthropic could not assume the verify role". Our roles have fixed names like `anthropic-efs-ingest`. I thought those were fine?*

Not for a new bucket. With Enterprise Frontier Safeguards customer-owned storage (in beta), work through these in order:

1. **IAM role names.** A new bucket with fixed role names such as `anthropic-efs-ingest` fails this check. Delete that External Storage, register a new bucket name, and use the setup file from Anthropic.
2. **Setup origin.** If the names aren't the cause, confirm you built the setup from Anthropic's setup file.
3. **Organization policy.** See whether an AWS organization policy is blocking Anthropic.

Your case matches the first item.